Enterprise plan organizations kept access to the Claude Science desktop app until it ended on January 8, 2027. That was later than for Pro, Max, Ultra and Team plans, whose access ended on December 16, 2026. The standalone app has since closed for Enterprise organizations too, and Claude Science is now in Claude.